**`~/.claude/dev-mods/`**

This path, followed by a session's ID, is that Claude Code session's mods folder. Each mod Claude writes (a plugin with an event-handling entry file) gets a directory of its own there, for example:

```text
~/.claude/dev-mods/3f2a9c1e-5b7d-4e8a-9c21-6d0f4b8a7e13/git-branch/
```

The mods folder is a protected path. In `default` and `acceptEdits` permission modes, Claude Code therefore has you approve every file of the mod before Claude creates it. Use v2.1.287 or later.